**Q: I assumed I could call the Zoom plugin's React Native Video SDK skill directly, the way I run `/debug-zoom`. Is that how it works?**

No. In the Zoom plugin in anthropics/knowledge-work-plugins, `/debug-zoom` is one of the explicit slash workflows, but the `zoom-video-sdk-react-native` skill is marked as not user-invocable. Its frontmatter sets that flag and then lists trigger phrases:

```yaml
user-invocable: false
triggers:
  - react native video sdk
  - zoom react native video sdk
  - "@zoom/react-native-videosdk"
  - custom video react native
  - react native session join
  - zoom videosdk react native
```

Six phrases appear there. Five are plain wordings of the topic, such as "custom video react native", and one is the package name `@zoom/react-native-videosdk` itself.